**Can any product that actually answers questions stay non-promptable, or is Q&A always promptable on Claude Platform?**

Question answering can stay non-promptable, and the typical airline support assistant shows how. Passengers ask in their own words, yet the product is non-promptable because of limited output. Its answers are drawn only from the airline's flight data, its policies, and the customer's bookings. Each answer is checked against those sources before it is displayed, and other requests are declined.

Compare a general-purpose assistant, which Claude Platform classifies as promptable: end customers ask anything and get Claude's answers as written. The classification follows what end customers can do, so an airline assistant built without those limits has to be classified on its own behavior.